Thinking on Claude Haiku 5.5 is on by default, and its tokens count toward `max_tokens`. Lowering the effort level reduces it. At `high` effort or below, a Claude API request can also switch it off:

```
thinking: {"type": "disabled"}
```

At `xhigh` or `max` effort, that setting returns a 400 error. Those two levels need adaptive thinking, obtained by leaving out the `thinking` field or by sending:

```
thinking: {"type": "adaptive"}
```